**Am I remembering correctly that Kindora got 50 nonprofits in its very first week of beta?**

You are. Kindora, which uses Claude to help nonprofits find funders worth approaching, launched its beta in August 2025, and 50 nonprofits signed up in the first week. By the end of the beta period that fall, 200 had joined the platform. Anthropic's case study reported 328 nonprofits on Kindora within months of the beta launch. It also reported that monthly signups roughly doubled from January through March 2026.